Screen-sharing with the organization's Owner, a toy maker's developer walks through hooking up a design-asset MCP server whose private identity provider has an MCP tunnel route in Claude Enterprise.

They are setting **Tunnel OAuth configuration**. In claude.ai, the Owner opens **Organization settings > Connectors** and removes any existing connector for the server, which makes each member connect again. Next come **Add** or **Add connector**, the custom connector option, and **Web** if a type is requested. The URL is the MCP server's tunnel hostname plus its path. After the name and authentication settings, the Owner opens **Advanced** if it's there, uses OAuth as the **Sign-in method**, and turns on the setting under **OAuth client**. The values and any client ID go in last, followed by **Add**. Correcting a value later means removing the connector and adding it again.